October 22, 2024 is the date on which an Anthropic-defined tool for working with files first became available to Claude. It launched alongside Claude Sonnet 3.5, a model that is now retired, and covered viewing, creating and editing files. Its command set at launch consisted of `view`, `create`, `str_replace`, `insert` and `undo_edit`. This initial version of the text editor tool was named `text_editor_20241022`.